**Who can read what Claude Haiku 5.5 was thinking? I want the complete list before I design escalation paths.**

Six other models read Claude Haiku 5.5's thinking blocks: Claude Opus 5.5, Claude Sonnet 5.5, Claude Opus 5.6, Claude Sonnet 5.6, Claude Fable 5.2 and Claude Mythos 5.2. No other model does, so Claude Opus 5 and Claude Fable 5.1, for example, are out. Escalating a conversation from Claude Haiku 5.5 to any of the six preserves the reasoning: the replayed blocks reach the new model instead of being dropped. Coming in from below works too, because a conversation moved from Claude Haiku 4.5 to Claude Haiku 5.5 keeps its thinking. These switching rules are the same on every platform that offers both models.